Data engineer Sofia is auditing a reporting pipeline that pulls Claude token and spending figures, some as trends and some per person. She wants to know which of its calls are older-style ones.

Four endpoints under the Claude API's `/v1/organizations/analytics/` path are marked [Legacy] in the beta reference. All are GET requests, and all cover a date range:

```
GET /v1/organizations/analytics/usage_report
GET /v1/organizations/analytics/user_usage_report
GET /v1/organizations/analytics/cost_report
GET /v1/organizations/analytics/user_cost_report
```

`usage_report` (Get Token Usage Over Time) gives token usage over time, and `user_usage_report` (Get Per-User Token Usage) gives token usage per user. `cost_report` (Get Cost Over Time) gives cost in USD over time, and `user_cost_report` (Get Per-User Cost) gives cost in USD per user. The names follow a pattern that helps Sofia search her code: each ends in `_report`, and the per-user versions begin with `user_`.